Claude Code users can work with an open Blender scene too, and so can people using other clients that speak the Model Context Protocol (MCP). Claude Desktop is not the only option, because the integration rests on that open protocol. The integration is the Blender connector, which gives access to the scene through Blender's Python API.